The Claude Financial Data Analyst quickstart gets its Claude API key from a `.env.local` file that the developer creates in the root directory:

```env
ANTHROPIC_API_KEY=your_api_key_here
```

Once that file exists, the development server is started with this command:

```bash
npm run dev
```

The running app is then opened in a browser at http://localhost:3000. These are the last steps of the installation described in the project's README.